A translation agency in Osaka has a backend written partly in Go and partly in Java. The team wants a spending ceiling on each document job that an agent performs, and its settings form has fields for a yen amount and a "kind of cap" dropdown.

Neither field maps onto Claude Managed Agents (beta). A session's `budget` object has a `type` that is always `limit`, so the dropdown can go. Beside it sits `max_list_cost`, which holds an `amount` and a `currency`. `USD` is the only currency currently supported, so the form has to collect or compute a US dollar figure.

```json
{
  "type": "limit",
  "max_list_cost": {"amount": "300", "currency": "USD"}
}
```

The `amount` counts US cents as a string, making this a $3 cap. Field spelling depends on the SDK: Java and PHP use `maxListCost`, while C# and Go use `MaxListCost`.